Every morning a ski resort publishes a slope-conditions blurb written by Claude. The engineer tried two prompt revisions; the first was a clear gain and the second a step back, yet the eval report presents the second as the winner.

That is the fallback at work in the hillclimb report, which is built from `state.json` (schema `hillclimb/v2`). Each version under test is a variant, and order in the `variants` array matters: the first entry is treated as the baseline, and when `summary.best_variant` is missing, the last entry is assumed to have won. Naming the winner by its variant id settles it:

```json
{
  "variants": [{ "id": "baseline" }, { "id": "v1" }, { "id": "v2" }],
  "summary": { "best_variant": "v1" }
}
```

This excerpt omits the required `metrics` and `examples` arrays. The baseline must remain first in the list.